# Worked example: tracing six tool calls through Claude Agent SDK rules

A Python agent on the Claude Agent SDK runs locally in `default` permission mode, with no hooks or ask rules, a `github` MCP server, and a `canUseTool` callback that decides calls still needing approval. Its rules are:

```python
allowed_tools=["Read", "Grep", "Edit", "Bash", "mcp__github__get_*"]
disallowed_tools=["Bash(rm *)"]
```

**1. `Read` on a network path.** `Read` and `Grep` are otherwise auto-approved, but allow rules never cover a file-reading tool's network-path reads, so this call isn't approved by the entry.

**2. `Edit` on a protected path.** The bare `Edit` entry approves most edits. Exceptions include `Edit` and `Write` calls on protected paths in a local session and the actions no mode auto-approves, so this one is not covered.

**3. A `get_` tool from `github`.** The glob follows a literal `mcp__<server>__` prefix naming one configured server, so it matches. Had the entry been `mcp__*` or `*`, it would have been ignored.

**4. `rm notes.txt`.** The command matches `rm *` as written and is denied. The result would be the same in any mode, even `bypassPermissions`.

**5. `/bin/rm notes.txt`.** The deny pattern doesn't match this spelling, so the call falls through to the permission mode. `default` mode passes it to the allow rules, where the bare `Bash` entry can approve it.

**6. `rmdir` on a target recognized as a critical path.** The `Bash` entry can't approve recognized `rm` or `rmdir` critical-path removals. Some permission modes ask and others deny, and any removal that reaches `canUseTool` must be allowed or denied there.